"Failed" is the only error label in a landscaping franchise's teardown tool, and branch managers keep asking what it means. The tool removes finished job workspaces, which are Claude Enterprise projects in the new projects experience, through the Compliance API's Delete project endpoint.

The response says more than that, so the label can too:

| Response | Meaning |
| --- | --- |
| 200 | The project is gone. |
| 403 | Organization settings refused the delete. |
| 409 | Sessions block the delete, and nothing was deleted. |
| Timeout, 429, or 5xx | Treat as a partial delete and retry. |

For that last row, sessions already deleted stay deleted. Don't repeat the call if the `x-should-retry: false` header is present. Otherwise repeat with backoff after a timeout or 5xx, and wait at least `retry-after` seconds after a 429.